**I heard the Pitch plugin has dedicated tools for share links and for seeing visits to them, separate from the deck-building ones. Is that accurate?**

It is. The Pitch plugin in the Claude marketplace lists five tools for share links and engagement tracking:

```
create-presentation-link
list-presentation-links
get-presentation-link-analytics
get-presentation-link-visit
list-presentation-link-visits
```

Two of them are named for the links themselves (creating one and listing them), one for a link's analytics, and two for visits, either a single visit or a list of them. They correspond to the listing's statement that users can set up share links and track engagement on their presentations.